**Do I have to tear down global tracing to quiet a noisy script?**

*Hi all! Our PHP app has OpenTelemetry registered globally, and a chatty batch job fills our trace view with Claude API spans. I figured the only fix was skipping the tracer provider registration, which would kill tracing for everything else too.*

You can leave the global registration alone. The Anthropic PHP SDK lets you turn OpenTelemetry spans off for one client by passing `false` to the `openTelemetry` named argument:

```php
use Anthropic\Client;

$quietClient = new Client(openTelemetry: false);
$client = new Client();
```

Give `$quietClient` to the batch job and use `$client` for the Claude API calls you still want traced. The setting applies to the client it was passed to, so spans are off for `$quietClient` only.